**Does every Claude OpenTelemetry destination get everything from the whole org, or are there knobs?**

There are two. A destination is the configuration that sends Claude API spans to your observability platform, and its form in the Claude Console scopes what gets delivered.

**Workspaces** picks whose spans arrive, with three options: **All**, **Selected**, or **All except**. **Span content**, found in the **Traces** section, picks how much each span carries: **Metadata only** or **Full content**.

For example, a destination meant for one team's dashboards could use **Selected** with that team's workspaces and **Metadata only**. An organization-wide one could use **All** with **Full content**.